**Shutting down background runs you no longer need**

If a task in Claude Managed Agents (beta) turns out to be unnecessary, its workflow runs (server-side executions of programs that coordinate many agents) are shut down through the agent: send a `user.message` that asks it to stop them. Check the session's state beforehand. A session sitting `idle` with `budget_reached` answers any such message with 400, so the budget has to be raised or removed first. To confirm that a run was stopped, look at its `result`, which reads `{"type": "stopped"}`.